**On-call handoff: support bot failing on some requests since the version bump**

Our support bot reaches Claude through raw HTTP calls to the Messages API, so the service writes the required `anthropic-version` header itself. Anthropic's client SDK would set that header for us, but this service does not use it. Yesterday's deploy changed the value:

```
anthropic-version: 2026-10-21
```

**Cause found: sampling parameters.** The summarizer route still sent `top_k`. Claude API version `2026-10-21` removed `temperature`, `top_p`, and `top_k` from Messages API requests, and a request containing even one of them gets a 400 error. Pointing the route at another model cannot help, because the rejection applies on every model. All three keys are now deleted from the route's request body.

**Still to check: replayed conversations.** The same version added two 400 errors about content blocks. One is triggered by a `document` block placed directly in an `assistant` message. The other is triggered by a `text` block whose `citations` array is non-empty when that block appears in a `user` message, either directly or nested in a `search_result` block. Please search stored transcripts for both patterns.

**Leave alone: the older Bedrock route.** On Amazon Bedrock, `2026-10-21` was made available for Claude 4.7 and later models only. One route runs a model earlier than Claude 4.7 on Bedrock, so it keeps the API version that it uses today. The version was also released on the Claude API, Claude Platform on AWS, Microsoft Foundry, and Claude Models on Google Cloud (Anthropic managed and Google managed).